A software packager named Omar installs the AWS CLI on company Macs into a tools folder that isn't on users' PATH. Developers call it by its full path in their scripts. He is rolling out Claude with a named AWS profile, which requires AWS CLI v2, and he was about to edit PATH on every machine so that the app could find the program.

That edit isn't necessary. Claude Desktop on 3P with Amazon Bedrock has the key `inferenceBedrockAwsCliPath`, labeled **AWS CLI path**, which takes the absolute path to the `aws` executable as a string. It is available since version 1.13576.0. Omar enters his install location, for example `/opt/tools/bin/aws`, in the optional field of the **Bedrock credentials** card. On machines where `aws` is already on PATH, he can leave the key unset, and the app finds the executable there.